A regulatory affairs associate at a small device company has drafted her trial's design. She still lacks the later operational material on broken rules, publishing and investigators' money, and she wants to know whether Anthropic's tooling drafts it.

The clinical-trial-protocol skill in the anthropics/healthcare GitHub repository does, in its operations step. The file `04-protocol-operations.md` tells Claude to write four subsections with set lengths: Section 10.10 Protocol Deviations (30 lines), Section 10.11 Publication and Data Sharing Policy (40 lines), Section 10.12 Conflict of Interest Policy (30 lines) and Section 10.13 Additional Considerations (20-40 lines).

She should treat the result as a draft. The protocols this Claude Code skill generates are preliminary only, and they do not constitute an official determination or approval by FDA or by an institutional review board (IRB).